**Q: I figured any size violation on a Claude Tag domain entry would come back as `domain_limit_exceeded`. My error handler never fires, though. Why?**

That code belongs to a single limit. The Claude Tag API (beta, Claude Enterprise only) returns `400` with `domain_limit_exceeded` when you add an entry to a Bundle that already holds 500. Limits on the contents of an entry behave differently. Each list in `match` must have 1–100 items, and each path pattern must be 1–1,024 bytes long, measured in bytes. A request outside either range returns `400` with no error code at all. So a list of 101 items, an empty list, or a 1,025-byte pattern bypasses a handler that looks for the code. Handle code-less `400` responses separately.